Adding an endpoint for Claude Managed Agents webhooks cannot currently be scripted through an API call, as no endpoint-management API is available yet. Registration is done in the Console instead. A developer who wants to replace an endpoint's signing secret with a new one (secret rotation) goes to the same location, which is reached by opening Manage and then Webhooks.